**Per-plugin directories in `.claude-plugin/types/`**

Among the type definitions Claude Code writes to a mod's `.claude-plugin/types/` directory are directories named after other plugins. There is one for each plugin that the mod's `plugin.json` lists under `dependencies`. Each contains an `index.d.ts` declaring what that plugin adds to the mods API, the `$` object through which a mod's hooks reach outside themselves. A mod is a Claude Code plugin with a hooks module, and it calls for Claude Code v2.1.287 or later.